Before he cites a number in a grant proposal, a program officer at a small charity wants to know what kind of study stands behind it. His colleague got the figure through the IHME GBD connector for Claude. The connector draws on the Global Burden of Disease (GBD) study of the Institute for Health Metrics and Evaluation (IHME). The connector's marketplace listing describes that study as "the largest and most comprehensive effort to quantify health loss across places and over time." That description is the listing's own claim, and it names two dimensions the officer can use: comparisons between places, and change across years. His proposal concerns how one country's health loss has shifted, so both dimensions apply, and he can attribute the figure to IHME's GBD study.